Every `Example` in hillclimb state schema v2, the `state.json` format behind the claude-api skill's eval reports, must supply three fields. `id` and `prompt` are strings. `results` maps a variant id to an array of `RepResult` objects, each recording one repetition of the example.

```ts
{
  id:      string,                          // REQUIRED
  prompt:  string,                          // REQUIRED
  results: { [variant_id]: RepResult[] },   // REQUIRED (may be empty per variant)
}
```

Although `results` is mandatory, the array under a particular variant is allowed to be empty. All remaining `Example` fields are optional.